A newsroom's headline tool runs its first step from a script owned by the data desk and its second from the editors' web app. Asking Claude's API to compare the two steps keeps yielding "not found", although they run moments apart.

Cache diagnostics, the Messages API feature that compares a request with the one named in `diagnostics.previous_message_id`, requires both requests to run in the same organization and workspace. If they do not, the result is `previous_message_not_found`. The check depends on the platform:

- On the Claude API, compare the `anthropic-workspace-id` response header on the two responses.
- On Claude Models on Google Cloud (Anthropic managed), compare the workspace ID in the two request URLs.

If the workspaces match, confirm that the earlier request included the `diagnostics` object, since omitting it produces the same result.